`claude-opus-5-6`, when named as the advisor model in the Claude Messages API advisor tool (beta header `advisor-tool-2026-03-01`), returns encrypted advice. A successful call yields this shape, with the ciphertext shortened:

```json
{
  "type": "advisor_tool_result",
  "tool_use_id": "srvtoolu_abc123",
  "content": {
    "type": "advisor_redacted_result",
    "encrypted_content": "..."
  }
}
```

Your application can't read `encrypted_content`. Include the block unchanged in later requests, and the server decrypts it for the executor, which is the model that consulted the advisor and is carrying out the task.